Nobody on Amara's team has seen a warning in weeks of SSH sessions from Claude Desktop, and she is ready to record the server's isolation as working. The sandbox there comes from the host's own Claude Code managed settings, since the Claude Desktop policy has none.

Silence isn't proof that the sandbox runs. For a sandbox that the host's settings turn on, Claude Desktop 4.16336.0 or later reports only `cannot_start` and `unsupported`. It uses the same messages, `/status` value and collector event as for a sandbox from the policy. The **Sandbox** row in `/status` appears only after such a report.

To confirm, Amara has a user ask Claude to run the two commands documented under "Check that sandboxing works". If a report does appear and she changes the host, she checks the fix in a new session.